**Q: I'm new to the openshell-policy example in claude-quickstarts. Which piece gathers the record of what my agents' sandboxes were allowed to do, and where does it end up?**

That is `agentpolicy collect-audit`. In the openshell-policy reference in anthropics/claude-quickstarts, it follows the OpenShell gateway's `WatchSandbox` stream for every sandbox labelled `app=openshell-policy`. It keeps the allowed decisions and tags each one, inside OCSF's `unmapped` object, with the Managed Agents session and the profile, which is the kind of agent the policy is for. The records are appended to `state/ocsf/<profile>/<session>-gateway.jsonl`. The command also saves a resume cursor for each stream, so a collector that is restarted picks up at the point where it stopped.